Aiko leads infrastructure at a game studio. Her asset-processing agents run on Claude Managed Agents, and she wants their working environment on the studio's own build machines, where the large texture files already sit. She also wants the agents to keep memory there.

Self-hosted sandboxes are the matching feature. The Anthropic Python SDK added support for self-hosted sandboxes in Claude Managed Agents, along with sandbox helpers, in version 0.103.0 on 2026-05-19. Memory for self-hosted sandboxes came later: version 0.125.0, released on 2026-08-19, added self-hosted sandbox memory and Managed Agents web search config.

For sandboxes and their helpers alone, 0.103.0 is enough. Because Aiko wants memory in the self-hosted sandbox too, she sets 0.125.0 as her minimum version, which also gives her the web search configuration.